**Got `503` and `x-should-retry: true` when removing a Plugin installation setting in the Claude Plugins API. I retried and got a 404. Did it fail?**

No, the setting is gone. On the Remove Plugin Installation Setting endpoint (`DELETE /v1/organizations/plugins/{plugin_id}/installation_settings/{target}`, for Claude Enterprise organizations), the right response to `503` with `x-should-retry: true` is to wait a second or two and send the same removal again. A `404` on that repeat tells you the setting has already been removed, so your code can treat it as done.

The 503 itself can appear when several installation-setting writes for the same Plugin arrive at the same time. Removals count among those writes, so send them one at a time.